**Suppose someone mistypes the subject prefix on our AWS federation rule for the Claude API. Can I add a second safeguard tied to our account?**

You can pin the AWS account ID. The identity token has a claim named `https://sts.amazonaws.com/`, and that claim contains an `aws_account` field. A Workload Identity Federation rule can match this field with a CEL `condition`, an expression evaluated as part of rule matching.

The condition acts as a second check against a misconfigured `subject_prefix`. Use it alongside a narrow prefix: pin the full role ARN, `arn:aws:iam::<account>:role/<role-name>`, with no trailing `*`.